The NPI Registry connector, which lets Claude validate, look up and search US healthcare providers in the CMS NPPES registry, is added for a Team or Enterprise organization by an organization owner. The owner follows four steps:

1. Navigate to Admin settings > Connectors.
2. Click "Browse connectors".
3. Click "NPI Registry".
4. Click "Add to your team".